**Getting the file-copying container into your registry**

Sandbox pods on Kubernetes need an extra container before a self-hosted Claude Managed Agents server can copy files in and out of them, and you build that container's image yourself. The starting point is the top directory of the running release's archive. No new variable values are needed, since the registry, tag, and platform match those used for the other images.

```bash
docker buildx build --platform "$PLATFORM" -f kubernetes/filesync/Dockerfile -t "$REGISTRY/cma-filesync:$TAG" --push .
```

The result, used by the preview Files API, is pushed as `$REGISTRY/cma-filesync:$TAG`.